A teaching fellow at a law school clinic wants to read the interview questions students will use with new clients, and she needs to know where they are stored. Her clinic uses Claude for Law School Clinics, the legal-clinic plugin in Anthropic's claude-for-legal GitHub repository. The plugin's `/client-intake` skill draws on intake templates, which are sets of questions organized by practice area, and it keeps them in this folder:

```
legal-clinic/skills/client-intake/references/intake-templates/
```

The folder holds one file for each practice area the clinic handles. A clinic that takes both housing and immigration cases would therefore have a separate template for each. To review the questions for a particular area, the fellow opens that folder and reads the file named for it, such as `housing.md` or `immigration.md`.